A backend developer named Mei is writing a support application in Python. Her code has to create mailboxes for agents, follow conversations, handle attached files, and react when new mail arrives. A colleague on the same project writes in TypeScript.

The `agentmail` component of the AgentMail plugin in the Claude marketplace is intended for this kind of work. It is for building with the AgentMail SDK (software development kit), in either TypeScript or Python, so it applies to both developers. Its listing names these workflows: inbox, message, thread, draft, attachment, domain, allow/block list, pod, webhook and WebSocket. It also includes programmatic agent sign-up. Mei's requirements line up with the inbox, thread and attachment workflows, along with the webhook and WebSocket ones. The component shares its name with the plugin but is one of six parts.